Three months into her PhD, a neuroscience student has not yet talked with her advisor about how her project will be judged, and she wonders whether it can wait until results arrive. The Optimization Function Selection skill in Anthropic's bio-research plugin advises against waiting. Its principle "Articulate Early" says to discuss the evaluation framework, meaning the metrics that define the project's success, with mentors before being 2 years in. The reason it gives is that "Explicit framing prevents years of misalignment." The skill supplies wording for the conversation. She can begin with "I want to make sure we're aligned on how this should be evaluated," state the framework and her score on each axis, and then ask, "Do you agree, or do you see it differently?"